**Reading connection logs: why did these streams show no live text?**

The four log summaries below come from a client of Claude Managed Agents (beta). The client wants event deltas, which are `event_start` and `event_delta` events that preview assistant text before the buffered `agent.message` carries the complete reply.

**Log A: buffered events only, and the URL has no query string.** This connection never opted in. Another connection to the same session did pass `event_deltas[]`, but the parameter applies per connection, not per session, so it doesn't carry over.

**Log B: `event_deltas[]=agent.message` is present, yet no preview events appear.** The turn may never have touched the thread being streamed. List the session's threads to find which one ran:

```http
GET /v1/sessions/{session_id}/threads
```

Then open that thread's stream with the same parameter.

**Log C: opted in, with no deltas for the first reply.** Timestamps show that the connection opened after the model request had started. Such a connection receives no deltas for the event in flight. Deltas go only to a connection that opted in, while it is open, and this holds for the session-level stream and for each session thread stream.

**Log D: the request failed before any event arrived.** The status code narrows the cause:

- A 400 that names `event_deltas` means that the value is not accepted. Only `agent.message` and `agent.thinking` are valid.
- A 404 on the stream URL means that the path is wrong, an ID is wrong, or the request has no managed-agents beta header at all.

Logs A and C describe working streams. A client that gets no previews still receives a complete, correct stream of buffered events.